**Is the Managed Agents agent toolset all-or-nothing? I assumed that dropping web search and web fetch meant dropping the whole toolset from my Java agent definition.**

It can be adjusted tool by tool. The `BetaManagedAgentsAgentToolset20260401Params` builder accepts repeated `.addConfig(...)` calls, each carrying the configuration of an individual tool. Web fetch and web search have separate config classes, so turning both off takes two calls with `enabled(false)`:

```java
.addTool(BetaManagedAgentsAgentToolset20260401Params.builder()
    .addConfig(BetaManagedAgentsWebFetchToolConfigParams.builder().enabled(false).build())
    .addConfig(BetaManagedAgentsWebSearchToolConfigParams.builder().enabled(false).build())
    .build())
```

Set `enabled` to true on `web_fetch` or `web_search` only when the job as described needs the web. A general-purpose or open-ended job keeps them off.